"Privacy Policy Check" is the title of the output that the privacy-legal plugin's policy-monitor skill (anthropics/claude-for-legal) produces in direct query mode, when a user asks about a proposed practice. It opens with a bottom line:

```markdown
**Bottom line:** [POLICY UPDATE REQUIRED / ADVISABLE / NO UPDATE NEEDED]
```

Sections follow for what's covered, what's missing, what conflicts, and timing. Each missing item explains why the gap matters, for a legal, reputational or consistency reason, and includes suggested language.